**Is it safe to answer a pending question near the limit?**

In an event-planning product, one agent has asked the app to look up venue availability and is waiting for the answer. A second agent, drafting invitations in another thread, has just paused for lack of funds. The developer hesitates to reply, fearing more spending, and is puzzled that the session does not mention the budget.

Claude Managed Agents reports this mix in a defined way. When one thread waits on a tool ask (a call the client must answer or approve) and another is paused at the budget cap, the session-level `stop_reason` is `requires_action`, not `budget_reached`.

Settling the ask does not trigger a model request, so the app should respond as it normally would. For the venue lookup, a custom tool call, that means sending `user.custom_tool_result`; for an approval it would be `user.tool_confirmation`.